**`with client.messages.stream(...) as stream` in a subagent request**

`with client.messages.stream(...) as stream` opens a streamed Claude API request through the Python SDK, and Anthropic's orchestration mode example uses it for every turn of a subagent (a nested agent handling one subtask). Inside the block, `stream.get_final_message()` yields the complete response. The call sets `max_tokens=64000` and passes `output_config={"effort": EFFORT}`, which puts subagents at the main loop's effort level, `"xhigh"` in this example.

```python
with client.messages.stream(
    model=model,
    max_tokens=64000,
    system=subagent_system,
    output_config={"effort": EFFORT},
    tools=[BASH_TOOL, REPORT_TOOL],
    messages=messages,
    timeout=REQUEST_TIMEOUT_SECONDS,
) as stream:
    response = stream.get_final_message()
```